**`UserProfileEnforcementStatus` (Claude API, User Profiles)**

`UserProfileEnforcementStatus` is Anthropic's enforcement status of a user profile in the Claude API. A user profile is the record that a platform registers for one of its end customers, so that each request can name who it is for. The type has four values:

```
UserProfileEnforcementStatus = "unrestricted" or "pending" or "restricted" or "banned"
```

This set is not closed, because more values may be added. A caller that receives a value it does not recognize should read it as `restricted`.